**Why do people tack `ls "$OUTPUT_DIR"` onto the end of commands in Claude's code execution tool? Looks redundant.**

It gives Claude evidence it otherwise lacks. The tool's description instructs Claude to share files by copying them into `$OUTPUT_DIR`, the directory whose top-level files are captured when a Bash call completes. The captured files show up as `file_id` entries in the result's `content` list, which your application gets and Claude does not receive. The `ls` output confirms the capture instead. Each Bash call has its own new, empty `$OUTPUT_DIR`, so the listing belongs in the same command as the copy. If your application depends on a file, prompt Claude to do this:

```bash
python /tmp/make_report.py && cp /tmp/report.pdf "$OUTPUT_DIR/" && ls "$OUTPUT_DIR"
```